Sensitive data can sit in Claude projects, chats, prompts, and files. Finding it in those places, identifying where it risks exposure, and applying data security and compliance controls to AI environments is what Sentra does through the Claude Compliance API. Claude Enterprise organizations expose conversation content through that API, whereas Claude Platform customers receive activity feed events only.